Three questions cover database trouble on self-hosted Claude Managed Agents under Docker Compose, a stack intended for development. Was the server's login refused, as a wrong password would cause? Did an established connection break? The output of `docker compose logs -f cma-server` settles those two. The third applies when that log shows no sign of either: can the server reach the database at all? Work through them whenever the readiness check answers `not_ready` and the check in the state `failed` is `database`.